Three actions on the claude.ai Security posture page leave a record: attesting to a control, changing that attestation, and clearing it. An attestation that ends without anyone acting, for instance on reaching its end date, may or may not leave one, so a missing record does not prove that the attestation is still in effect. These records are activities (or events) in the Compliance API Activity Feed, readable with the `read:org_audit` or `read:compliance_activities` scope.